**Q: We keep our Claude Code settings in a JSON file. For the GitHub Action, must I flatten all of that into an inline string?**

No, either form works. The optional `settings` input of the Claude Code GitHub Action accepts Claude Code settings as a JSON string written in the workflow or as a path to a settings JSON file. Since you already have a file, give its path:

```yaml
- uses: anthropics/claude-code-action@v1
  with:
    anthropic_api_key: ${{ secrets.ANTHROPIC_API_KEY }}
    settings: "/path/to/settings.json"
```

One use for the `settings` input is pre-approving built-in tools, which you do by adding a `permissions.allow` rule to it.